**My retry loop keeps resending a Claude API request that fails with "not available for HIPAA-configured organizations." What has to change?**

The request itself. For a HIPAA-enabled organization, a `400` like this means the request includes features that aren't eligible under HIPAA readiness:

```json
{
  "type": "error",
  "error": {
    "type": "invalid_request_error",
    "message": "The requested features are not available for HIPAA-configured organizations: code_execution."
  }
}
```

The message names what the API refused, here `code_execution`. Take the named features out, then retry. If the workload needs them and doesn't require HIPAA readiness, run it from a separate organization. When the retry succeeds, don't read that as proof the remaining features are covered; check your signed Business Associate Agreement (BAA) before sending protected health information.